A train/test split selected by low baseline score leaves a recognizable signature in eval results. During a hillclimb (iterative improvement of, for example, a Claude API prompt), the train set shows a healthy gain while the held-out set stays flat. The train cases were chosen for scoring badly, so they rise on re-run through regression to the mean, and the fixes target those tail cases more than the population.